Joining a Zoom meeting from a Windows app that authenticated with a JWT token takes a specific user type and a matching parameter struct. In the Zoom plugin's troubleshooting guide for the Windows Meeting SDK, the required type is `SDK_UT_WITHOUT_LOGIN`. The number, user name, password (empty when the meeting has none) and audio and video flags go into a `JoinParam4WithoutLogin`, which is placed in the `JoinParam` before `meetingService->Join(joinParam)` runs.

```cpp
JoinParam joinParam;
joinParam.userType = SDK_UT_WITHOUT_LOGIN;

JoinParam4WithoutLogin withoutLoginParam;
withoutLoginParam.meetingNumber = 1234567890;
withoutLoginParam.userName = L"Bot User";
withoutLoginParam.psw = L"meeting_password";
withoutLoginParam.vanityID = nullptr;
withoutLoginParam.customer_key = nullptr;
withoutLoginParam.webinarToken = nullptr;
withoutLoginParam.isVideoOff = false;
withoutLoginParam.isAudioOff = false;

joinParam.param.withoutloginuserJoin = withoutLoginParam;
meetingService->Join(joinParam);
```